A Write call that is cut off at the model's output limit is refused in full, and a single call carrying every finding of a large scan can hit that limit. Twenty findings is therefore the batch size for CLAUDE-SECURITY-RESULTS.md. The opening paragraph, Coverage, findings one through twenty and the What was verified paragraph go in with the initial Write; later groups of twenty are placed with Edit just above `## What was verified`. The rule belongs to the report spec of the Claude Security plugin for Claude Code and applies once a report passes twenty findings.